`content()` on the response of `client.messages().create(params)` yields the `ContentBlock` items of a Claude API reply in the Java SDK. A loop over them can check each block for thinking and for text; `t.thinking()` holds the reasoning and `t.text()` the answer. On Opus 4.7+, Sonnet 5+ and Fable / Mythos 5/5.1/5.2 the thinking string is empty unless the request set display to `SUMMARIZED`.

```java
for (ContentBlock block : client.messages().create(params).content()) {
    block.thinking().ifPresent(t -> System.out.println(t.thinking()));
    block.text().ifPresent(t -> System.out.println(t.text()));
}
```